The AWS Web Search plugin, offered in the Claude marketplace, relies on Web Search on Amazon Bedrock AgentCore. Through that service the plugin gives Claude current information from the web. The marketplace listing opens its description with this purpose: "Give Claude current information from the web with Web Search on Amazon Bedrock AgentCore."